**Approving or rejecting a paused tool call in Claude Managed Agents**

When a Claude Managed Agents tool call is waiting for your decision, your application settles it by posting an event that points to the triggering event's `sevt_...` ID and states a verdict. To turn a call down and suggest an alternative, send:

```json
{ "type": "user.tool_confirmation", "tool_use_id": "sevt_def456", "result": "deny", "deny_message": "Read .env.example instead" }
```

To let a call proceed, send:

```json
{ "type": "user.tool_confirmation", "tool_use_id": "sevt_abc123", "result": "allow" }
```

Both verdicts use the same event type, `user.tool_confirmation`, and differ in the value of `result`.